A mid-market plant often depends on software that is on-prem, a decade old, and backed by a SQL database with no API. Even SAP and Infor, described as having manufacturing's largest installed base, are said to lack an official MCP for business data. These are the claims of `custom-connector`, a skill in the Claude for Manufacturing plugin, which regards such conditions as the normal case rather than a failure and aims to turn "your system isn't supported" into scoped, buildable work.